**Q: My notes say Claude Sonnet 5 handles a million tokens of context but can write far less than that in one response. Do I have that correct?**

Yes. Claude Sonnet 5 has a 1M token context window and a maximum output of 128K tokens. These are two separate limits. The context window is the amount of text, measured in tokens, that the model can work with at once. The maximum output caps how many tokens it can generate in a response.

Anthropic lists both figures among its notes for developers migrating from Claude Sonnet 4.6. The same notes say that Sonnet 5's new tokenizer produces about 30% more tokens for the same text, which matters when you estimate how much material fits within either limit.